A biostatistician is reviewing a draft in which group assignment adjusts as enrollment proceeds to keep baseline characteristics balanced. The randomization text describes the method, but nothing connects it to how the data will be analyzed, and a colleague asks where to read more on avoiding bias by design.

Both points appear in Section 6.3 of the NIH-FDA clinical trial protocol template for Phase 2 and 3 IND/IDE trials, which Anthropic's anthropics/healthcare repository includes with its clinical-trial-protocol skill. When adaptive randomization or other methods of covariate balancing/minimization are employed, Section 6.3 should carry a cross link to the methods of analysis in Section 9, Statistical Considerations. The statistician therefore adds that link. For the colleague, the template points to the ICH Guidance for Industry E9 Statistical Principles for Clinical Trials, where design techniques to avoid bias can be found.